Try-with-resources, written `try (stream) { ... }`, closes each turn's stream when you use the streaming tool runner (beta) in Claude's Java SDK. `runner.streaming()` produces one `StreamResponse<BetaRawMessageStreamEvent>` per turn, and every one of them should be closed after use. Placing the `try` inside the `for` loop handles each response as it is finished. In this code `runner` is a `BetaToolRunner`, the helper that runs tools when Claude calls them.

```java
for (StreamResponse<BetaRawMessageStreamEvent> stream : runner.streaming()) {
    try (stream) {
        stream.stream().forEach(event -> IO.println("event: " + event));
    }
}
```